# Side by Side: Open-Ended and Expiring Uploads in the Claude Files API

The Files API stores a file for later use in Messages API requests, and an optional upload parameter, `expires_in_seconds`, decides how long the file lasts. The TypeScript upload below leaves the parameter out.

```typescript
import Anthropic, { toFile } from "@anthropic-ai/sdk";
import fs from "fs";

const client = new Anthropic();

const uploaded = await client.files.upload({
  file: await toFile(fs.createReadStream("report.pdf"), undefined, {
    type: "application/pdf",
  }),
});
```

An expiring upload is the same call with one more property next to `file`, such as `expires_in_seconds: 604800` for seven days.

| | Parameter omitted | Parameter supplied |
|---|---|---|
| What ends the file's life | Deletion | Deletion or expiry |
| `expires_at` through `client.files`, no beta header | `null` | When the file expires |
| `expires_at` on requests sending `files-api-2025-04-14` | Not returned | When the file expires |

The last row matters for older code. `files-api-2025-04-14` is the beta header that such code sent, and under it the `expires_at` field comes back only for files that have an expiry. Without the header, an open-ended file reports an explicit `null`.

The supplied value follows strict rules. It must be a whole number of seconds, the count begins at the upload, and it must fall between 3,600 (1 hour) and 7,776,000 (90 days). A 30-minute lifetime is therefore too short to request and a six-month lifetime is too long. A file needed for six months fits the left column: it is uploaded with no expiry and deleted when the work ends.

Whatever value is chosen stays fixed, since an expiry can't be changed later. The right column also makes no promise about erasure. Expiry is not a guaranteed-deletion control, so its exact rules need checking before anyone relies on it for data handling.